An e-commerce integration agency found that a cleanup script had removed a stored credential, even though the script's role denied `aws-external-anthropic:Create*`, `Delete*` and `Archive*`.

On Claude Platform on AWS, credentials sit inside vaults, and any write to an individual credential counts as `UpdateVault`. Creating, updating, archiving and deleting one all map to that single IAM action:

```text
POST   /v1/vaults/{id}/credentials
POST   /v1/vaults/{id}/credentials/{id}
POST   /v1/vaults/{id}/credentials/{id}/archive
DELETE /v1/vaults/{id}/credentials/{id}
```

None of the three denied wildcards matches `UpdateVault`, so a role that is allowed it can still create, delete and archive credentials. To shut every write route under `/v1/vaults`, the agency denies four actions, each with the `aws-external-anthropic` prefix: `CreateVault`, `UpdateVault`, `ArchiveVault` and `DeleteVault`.